**Q: I'm new to on-call work and tend to flail when something breaks. Does Anthropic's knowledge-work engineering plugin have anything that walks me through finding a bug?**

It has `/debug`. In the engineering plugin from anthropics/knowledge-work-plugins, this slash command runs a structured debugging session with four steps: reproduce, isolate, diagnose and fix. To begin, type a description of the problem right after the command, as in this example:

```
/debug Users are getting 500 errors on the checkout page
```

From that description the session moves through the four steps in order, helping the user think through the problem systematically, from reproducing it to fixing it.